**Custom tools are the only tools with running or follow-up results**

A custom tool that the request defines is the one kind of tool whose `tool_result` may behave asynchronously in the Claude Messages API. Such a result can set `status: "running"`, and it can come after an earlier result for the same call. When the call belongs to any other tool, including a tool that the request doesn't define, either pattern makes the API return a 400 `invalid_request_error` before Claude is called.